Before setup, a team should gather three things: its public privacy policy URL, its standard data processing agreement (DPA) and one reference privacy impact assessment (PIA) it is happy with. These seed documents teach the plugin the team's real positions and house style. They are read after questions about controller or processor status, the regulations that actually apply, and which DPA terms the team accepts or refuses. This first run of the Claude for Legal `privacy-legal` plugin is the cold-start interview:

```
/privacy-legal:cold-start-interview
```